**What a request to open a page must contain**

Kwame is reviewing a colleague's MCP server code. The code is meant to send a user to a settings web page, but the outgoing parameters hold only the words "settings page" as an address, with no explanation and nothing naming the type of request.

This is URL mode elicitation, the Model Context Protocol way for a server to direct users to an external page. Under specification 2026-07-28, the `elicitation/create` request must specify three things:

- `mode: "url"`. Only form mode may omit `mode`, and clients must treat a request without it as form mode.
- `message`, a human-readable explanation of why the interaction is needed.
- `url`, a string giving the URL the user should navigate to. It must contain a valid URL.

The corrected `params` look like this:

```json
{
  "mode": "url",
  "url": "https://mcp.example.com/ui/set_api_key",
  "message": "Please provide your API key to continue."
}
```

URL mode's design may change in future protocol revisions.